Twelve points up on the tuning cases, zero on the cases held aside: that is the result for a voicemail-to-task app on the Claude API. Its developer built the tuning group from the cases that scored lowest at baseline.

A healthy train gain with a flat held-out set is the symptom of a train slice picked from the worst-scoring cases. Selecting on low baseline scores brings regression to the mean. Some of those cases scored low partly through bad luck, so they rise on a re-run by chance alone, even with nothing improved. The slice also steers fixes toward the tail rather than the whole population.

The remedy is a random split, stratified by `tags[0]`, that ignores baseline scores. Before round 1 of the hillclimb (the loop of changing and re-scoring), she confirms that baseline train and test means agree within noise and re-draws if they do not.